Someone at a ski-resort booking service is writing a script to sort the files in the company's S3 bucket and needs to know which folders come from Anthropic and which belong to the team.

In a customer-owned bucket for Enterprise Frontier Safeguards (EFS, in beta) on Claude Platform, every kind of file has its own prefix:

- `transcripts/` holds Transcripts, written by Anthropic.
- `review-cases/`, `review-summaries/`, and `review-notices/` hold Safety Case files, also written by Anthropic.
- `review-responses/` holds your team's responses. Your team writes there, and no Anthropic role can write, change, or delete those files.

The script shouldn't assume any file stays forever. The lifecycle rules in the setup file, which you get from the Claude Console when connecting the bucket, expire all of these files, responses included, after the number of days set for each.